**Availability of personal connectors on the Team plan**

Personal connectors in Slack channels, the Claude Tag feature that lets Claude use the tools on a user's own claude.ai account for that user's requests, are on for every organization on the Team plan. An admin has nothing to set up to make them available. Each user still approves connector use, because Claude asks before it starts using someone's connectors in a channel.